**Q: Our customer wants the corrective action report, but our internal 8D has stuff they shouldn't see. How does Claude for Manufacturing handle that?**

Through a redaction pass that a person reviews. An internal 8D (the eight-discipline corrective action report) contains cost data, other customers' names, supplier identity and internal process detail, and the root-cause-capa skill says that the customer version must contain none of these. The skill has Claude present the redaction as a reviewable diff, never as a silent filter, and the diff is the thing the quality owner approves.

One item is not eligible for removal. If the problem is a recurrence, that stays in the customer pack, because the skill treats taking it out as "misrepresentation, not redaction."